Years of tinkering left a screenwriting app with a small request builder made for the Claude API. Its author now wants the calls to run through the company's Google Cloud project without reshaping every payload.

Claude Models on Google Cloud (Anthropic managed) uses the same request format as the Claude API, on `/v1/{endpoint}` paths. The builder's habits carry over:

- `model` stays in the request body.
- The version travels in the `anthropic-version` header.
- Streaming, for showing dialogue as it is written, is switched on with a body field.

```json
{
  "model": "claude-haiku-4-5-20251001",
  "stream": true
}
```

That fragment shows only the two fields discussed. The address is what changes: requests go to `claude.googleapis.com`, the URL includes the workspace ID, and it ends in a Claude API path such as `.../invoke/v1/messages`. Authentication uses Google Cloud credentials.